**Managing Claude Tag in Slack from a script**

Mei administers a Claude Enterprise organization that uses Claude Tag in many Slack channels. She adjusts channel settings one by one and counts adoption by asking team leads, and she would like to do both from code.

The Anthropic TypeScript SDK covers this in two steps. Version 1.3.0 (2026-10-23) added Claude Tag endpoints for Claude Enterprise organizations. Version 1.8.0 (2026-11-10) added `reply_mode` to Claude Tag Slack channel settings, and it added Claude Tag metrics to the analytics summaries report and the analytics users report.

Mei installs version 1.8.0 so that her script has all three pieces. It works with `reply_mode` in each Slack channel's settings and reads the Claude Tag metrics from the two analytics reports. The endpoints were introduced for Claude Enterprise organizations, which is the kind that Mei runs.